**`client.beta.files` and its equivalents in other SDK languages**

`client.beta.files` is where the Python, TypeScript and Ruby Anthropic SDKs expose Files API features that are still in beta. Ordinary Files API work, such as uploading and downloading, goes through the stable namespace, `client.files`. The other languages name the pair differently:

| SDK | Beta | Stable |
| --- | --- | --- |
| C#, Go | `client.Beta.Files` | `client.Files` |
| Java, Rust | `client.beta().files()` | `client.files()` |
| PHP | `$client->beta->files` | `$client->files` |

In PHP, the beta namespace's classes are in `Anthropic\Beta`.